# Troubleshooting: the API refused an axt-verify request

**Applies to:** `axt-verify`, Anthropic's open-source verifier for the Access Transparency transparency log (beta). A checkpoint is the log's signed summary, and an inclusion proof shows that one event is committed under it.

An HTTP refusal can be a setup mistake, a timing effect or a security finding. What decides it is the request that was refused and when.

**`401` or `403` before any checkpoint has verified.** The API rejected your key, and the tool exits with status `2`. That status is reserved for usage and configuration errors, which also include a missing or malformed flag, no `ANTHROPIC_COMPLIANCE_ACCESS_KEY`, and a state file that cannot be read or belongs to another origin. Correct the setup.

**`400`, `401`, or `403` on the inclusion proof of an event the Activity Feed served you.** This is exit status `1`, a verification failure. Keep the state file and output, and report it to your Anthropic account representative or Anthropic support. Two related cases get the same status: a proof returned for another `leaf_index` than the one requested, and, in `events FILE`, no proof before the wait ends for an index that the latest checkpoint already covered when the check began.

**`404` on the inclusion proof of a brand-new event.** The event was served moments before a covering checkpoint was published. Retry after a short delay, and escalate if the proof is still unavailable a day later.

**A failure with no refusal.** An event whose `organization_uuid` is not the `--org` value fails with status `1`. When a parent organization runs `events FILE` on an export spanning several children, every other organization's event fails this way. Split the export by organization and give each part its own `--org`.